Writing functions without writing a schema is the unusual workflow of one of Claude's built-in tools. Ordinarily, giving Claude a tool means producing a JSON schema, so the model knows the tool exists, and pairing it with a function that executes the request; `add_duration_to_datetime` is an example of such a custom tool. For viewing, editing and creating files, the schema step disappears because Claude carries that definition itself. The handlers are still the developer's job, and the tool that works this way is the Text Editor Tool.